While cleaning up a cluster, an administrator at a real estate platform removed some stored credentials that looked unused. At the next Helm rollout, the new pods that link Claude to the listings tools refuse to start.

Two pod statuses of a Claude Enterprise MCP tunnel send him to Kubernetes Secrets, and each points to a different one.

`CreateContainerConfigError` concerns the connect token. He checks that the `tunnel.connectTokenSecret` value names a Secret and that this Secret has a key called `connect-token`.

`Init:0/1` concerns the server certificate. If the certificate's Secret is missing, or one of its keys is, he either runs setup again or creates `tunnel-tls` again.

He should make the repair immediately, because during a stalled rollout the old pods serve only until they restart.